A student runs the Claude Cookbook's scheduled repository reviewer notebook and sees three findings where the recorded run shows two, with different wording. She wonders whether her setup is broken. This Python Claude Agent SDK recipe expects variation between runs. The reviewer may phrase findings differently, assign different ids, report extra lower-severity observations, or split one planted bug into several findings. The missing zero guard, for example, can arrive as one finding or as separate `divide` and `average` findings.

She should compare substance. A correct first run reports both planted bugs. The ids in `resolved`, the follow-up's list of findings that no longer apply, follow what the change fixed, however the reviewer split them. Continuity between the runs is proved by the fields on the `RESUME-LINK` line: `same_session`, `prior_review_id_echoed` and `recalled_findings`.